Elena's process quits right after starting, and the log file she configured says nothing about why. She suspects the working directory, since she recently moved it to a network mount.

She operates a runner for a Claude Code self-hosted environment, the public beta on Team and Enterprise plans that runs cloud sessions on an organization's own machines. From v2.1.225, the runner checks its `--base-dir` directory at startup, and the check can fail in two ways: `cannot create or write to base directory`, or a `[runner:fatal]` message that the check timed out. The runner prints both to stderr before it opens the file named by `--log-file`, so neither message reaches that file. Elena should look in the terminal where she launched the runner or, if it runs in a container, in her platform's container logs.